**How many federation rules should I plan for? I'm laying out Workload Identity Federation between our AWS setup and the Claude API, and the same app runs in dev, staging and prod.**

Plan on a separate rule for each environment, so three for that app. A federation rule maps a matching AWS identity token to an Anthropic service account, and production, staging and development workloads should each have a distinct one. What you want to avoid is taking a single rule and widening its `subject_prefix` until it covers all three. With one rule per environment, each `match` block can hold an exact subject with no trailing `*`: the environment's full role ARN, `arn:aws:iam::<account>:role/<role-name>`, or on EKS its `system:serviceaccount:<namespace>:<name>` value.